One helper function in a newsroom's archive tool sends everything through the same call. It worked for headlines, so the developer planned to reuse it for photos with captions, for passages of long investigations, and for ordering search results.

Anthropic has no embedding model, and this tool uses Voyage AI by MongoDB through the `voyageai` Python package. Voyage AI makes rerankers and four kinds of embedding models: general-purpose, multimodal, contextualized, and domain-specific. The method depends on the model:

- Text models use `embed()`.
- Multimodal models, suited to captioned photos, use `multimodal_embed()` instead.
- Contextualized chunk models, whose chunk vectors capture full document context, use `contextualized_embed()` instead.
- Rerankers, which order a list of documents by relevance to a query, use `rerank()`.

The headline call stays as it is:

```python
import voyageai

vo = voyageai.Client()
result = vo.embed(["Council approves budget"], model="voyage-4", input_type="document")
```

The other three jobs each need their own method.